`ZoomCCInterface`, `ZoomCCItem`, `ZoomCCContext`, `ZoomCCService`, `ZoomCCChatService`, `ZoomCCVideoService` and `ZoomCCScheduledCallbackService` are the seven core types of the Zoom Contact Center Android SDK, as listed in the Android Reference Map. That map is part of the contact-center skill of the Zoom plugin, a partner-built Claude plugin in the GitHub repository anthropics/knowledge-work-plugins. It keeps these core types under their own heading, apart from the SDK's listener types and enums.